A supervising analyst wants a quick way to confirm that a folder of collected documents all belongs to the same reporting period. The earnings-analysis skill in Anthropic's financial-services repository, part of the earnings-reviewer plugin, makes a date check mandatory before Claude moves from gathering materials to Step 3, extracting key metrics.

Five items must hold. Today's date is written down. The earnings release date is within 3 months of today. The earnings call transcript date matches the release date ±1 day. The 10-Q or 10-K filing covers the same quarter as the release. All materials show the same quarter, for example all saying "Q3 2024" with no mixed quarters. The supervisor can run the same five checks on the folder.